**Retention period for Claude Tag sessions** is an Enterprise plan setting that deletes inactive Claude Tag sessions. It applies to the thread, channel, and direct message sessions that Claude runs in Slack, and it accepts a period of 30 to 36,500 days without activity. Sessions that are already past the period when it's saved are included. The setting has no exemptions for a channel or a person. A deleted session can't be recovered, and nobody is notified of the deletion.